**If plan-payroll finds I'm short, it waits for my go-ahead before it starts working on collections, correct?**

Correct. In Anthropic's Small Business plugin, the plan-payroll skill has Claude give the cash verdict in one line before anything else: payroll is covered, tight, or short by a named dollar amount on a named date. A gate follows. When there's a gap, Claude presents it and waits for an explicit "see what we can collect" before moving to Step 2, where overdue invoices get ranked and reminders drafted. When payroll is comfortably covered, Claude instead asks whether you want to skip the collection step and go straight to preparing the run.